**Q: I'd expect a product like Vibecode to need a huge error-handling layer around generated code. Was the Claude integration slow and painful for them?**

Not according to Anthropic's case study, which says implementation moved quickly. Vibecode, the platform that turns plain-language descriptions into mobile apps, did not need extensive error-handling infrastructure, and the case study attributes that to Claude's reliable code generation. It also describes the API integration as straightforward, with predictable outputs that allowed Vibecode to move rapidly from testing to production. The wording is "extensive," so the claim concerns how much error-handling infrastructure Vibecode needed and does not say that it needed none.